# Unfinished business: what the application still owes after a Claude response with tools

When tools are involved, a Claude Messages API response can arrive while work remains. The `stop_reason` field, which reports why generation stopped, indicates what the application has to send next.

| Situation | `stop_reason` | What to send |
| --- | --- | --- |
| Claude calls one of your tools | `tool_use` | The result, after running the tool |
| A server-tool loop hits its iteration limit | `pause_turn` | The assistant content, so that Claude can continue |
| Claude finishes while an async call is pending | `end_turn` | That call's result, once it's ready |

The first row has a wrinkle. A `tool_use` response may include a server tool call whose result block hasn't appeared yet. That call completes in a later response.

The second row concerns server tools as well, but the cause is different: the loop stopped because it reached its cap on iterations.

The third row is the easiest to miss. `end_turn` is the most common value and normally means that Claude completed its response naturally and the response can be used. With async tools, however, Claude can end its turn while a call that the application answered with `status: "running"` is unfinished. A handler that only prints text blocks and exits never delivers that result.

These instructions change for a request that enables Resumable Messages, a beta feature under which a single turn can stretch across several requests. Such a request uses the Resumable Messages steps for `tool_use` and `pause_turn`, and also for `max_tokens`, `refusal` and `model_context_window_exceeded`.